Two systems can describe the same part while only one of them appends the revision, so that `4471-B Rev 2` fails to join with `4471-B`. Removing the suffix, which is rung 5 of the key normalization ladder, reveals the match. The removed revision is additional information and must not be thrown away: it goes into a column of its own, and the report notes that just one side carried revision data. In Anthropic's Claude for Manufacturing plugin, the `data-consolidate` skill names this Class 4, revision suffix mismatch.